`settings-hipaa.json` is an example `managed-settings.json` for Claude Code, intended for Claude Enterprise organizations setting up the HIPAA configuration. It includes sandboxing, a network allowlist, credential protections, and local data retention, which makes it fuller than Anthropic's four-key starting sample of `forceLoginMethod`, `forceLoginOrgUUID`, `allowedProviders`, and `cleanupPeriodDays`. It comes with `README-hipaa.md`, and both files are in the settings examples at https://github.com/anthropics/claude-code/tree/main/examples/settings.